One failed attempt to reach or authenticate with a Model Context Protocol (MCP) server is not final for a Claude Managed Agents (beta) session. The platform reports the failure in a `session.error` event, which includes a `retry_status`, and later tries the connection again. The timing of that new attempt follows the session's status: it happens on the next move from `session.status_idle` to `session.status_running`.